A freelance consultant works for two clients, each with its own Google Cloud project. He switches `GOOGLE_CLOUD_PROJECT` to the second client's project, starts Claude Code, and finds that requests are still addressed to the first client's project.

Claude Code on Google Cloud's Agent Platform (formerly Vertex AI) takes its target project from `ANTHROPIC_VERTEX_PROJECT_ID`. That value wins even when a different project appears in `GCLOUD_PROJECT`, in `GOOGLE_CLOUD_PROJECT`, or inside the credential file that `GOOGLE_APPLICATION_CREDENTIALS` points to. Changing any of those three does not redirect Claude Code.

When he moves between clients, the variable to update is this one, with the client's project ID substituted:

```bash
export ANTHROPIC_VERTEX_PROJECT_ID=YOUR-PROJECT-ID
```